Volunteers behind an open-source music player gave their bug-labeling bot access to GitHub, and they are debating whether its list of actions has to ride along in every request.

On Claude Platform, a server attached through the MCP connector brings a toolset that can be loaded or deferred. Anthropic measured both on August 19, 2026, using Claude Sonnet 5, a public GitHub MCP server and a 20-issue triage job, three runs each. Deferred cost $0.56 per run and loaded cost $0.70, a 20% saving. Both arms answered 17, 16 and 16 issues correctly.

One condition matters: those requests included no tool search tool. With the toolset deferred, no run called any server tool, while each loaded run called `issue_read` 3 or 4 times. If the bot's labels depend on reading issues through the server, the volunteers should confirm those calls still happen after deferring.